Hostinger Connector, a plugin in the Claude marketplace, works by connecting Claude to Hostinger's remote MCP server. MCP stands for Model Context Protocol, and because this server runs remotely, the user's machine needs no installation. The plugin requires no Node.js, no npm and no local server before Claude can start working with Hostinger services from Claude Code.